Version one of an admin console at a translation agency on Claude Enterprise lists events using an Admin API key. Version two should open a chat, show its files, remove abandoned projects, and display what happened in a Cowork session. The developer plans to reuse the same credential.

The Compliance API supports all of these, but its content operations require a Compliance Access Key carrying the relevant scope. That covers reading chat content, files, and project attachments. It covers deleting chats, files, and projects on demand. It also covers listing the sessions users run in Claude apps and agents, such as Cowork and Claude Code, and retrieving their transcripts. The Admin API key can keep reading the Activity Feed. For the new screens, the developer creates a Compliance Access Key and sends it in `x-api-key`. These content endpoints serve Claude Enterprise data only.